**Q: Every time we redeploy the Claude Code self-hosted orchestrator, in-flight `spawn-runner` hooks get cut off. Can it shut down gracefully?**

It can, on Claude Code v2.1.299 or later. What you're seeing is the default: `--shutdown-drain-sec <n>` is `0`, which stops running hooks immediately when `SIGTERM` arrives.

Give it a positive number and the orchestrator handles `SIGTERM` in stages. It stops polling for spawn requests, allows running `spawn-runner` hooks and any unanswered poll up to that many seconds to complete, and then stops whatever remains. For example, `--shutdown-drain-sec 90` grants up to 90 seconds.

The ceiling is `3600`, and the orchestrator enforces it at startup. The orchestrator is the optional autoscaling process of self-hosted environments, which are in public beta on Team and Enterprise plans.